Kenji, a freelance developer, opens his latest Claude API bill and notices a line with a minus sign in front of the number. He can't decide whether he received a promotional price or whether something extra is being taken from him, and he doesn't know how to record it.

The line is labeled "Applied balance." On a Claude API invoice, it means that a balance already sitting on the account was applied to the invoice automatically, which reduces the amount due. A negative applied balance is credit being used. It is not a new charge, and it is not a discount either, so Kenji shouldn't book it as a price reduction. He took no action to trigger it, because the balance is applied automatically. He records it as existing account credit put toward this invoice.